**Q: Checking my reading of the dcf-model skill: D&A and CapEx scale with revenue, but working capital scales with the change in revenue?**

That reading is correct. In the free cash flow build of the dcf-model skill in Anthropic's financial-services repository, with revenue in row 29 and the percentage assumptions in `$E$21` to `$E$23`, the 2024E column reads:

```
(+) D&A:        =E29*$E$21
(-) CapEx:      =E29*$E$22
(-) Δ NWC:      =(E29-D29)*$E$23
Unlevered FCF:  =E57+E58-E60-E62
```

D&A and CapEx are percentages of revenue, and the change in net working capital (NWC) is a percentage of the change in revenue. Unlevered free cash flow equals NOPAT (row 57) plus D&A (row 58) minus CapEx (row 60) minus the change in NWC (row 62).